**A sample I found uses `claude-mythos-5-2`. My company has never been through any Anthropic verification. What do I lose by not having it?**

In model terms, nothing. Claude Mythos 5.2 is the same model as Claude Fable 5.2: capabilities, limits, per-token pricing and API behavior all match. That includes the history-editing check (editing earlier turns invalidates thinking blocks), which both enforce for every account.

What differs is who can call it. Claude Mythos 5.2 is available only to organizations verified through Anthropic's verification programs, such as the Cyber Verification Program. Use the Mythos id only when your organization holds that access. Since yours doesn't, replace the id in the sample with `claude-fable-5-2`.